A coding assistant rewrites its system prompt on every turn to insert the current branch name. Its developer assumes Claude still draws on the reasoning from earlier turns, since those thinking blocks remain in the history.

Preserved thinking on Claude Platform sets the rule. Thinking blocks hold the reasoning Claude does before answering, and Claude uses blocks from earlier turns only when two conditions hold: the current model can read them, and nothing before them has changed. "Before them" covers the system prompt, the tools and earlier messages, so the rewritten system prompt breaks the second condition. Keeping that earlier content unchanged satisfies it.

On-demand compaction in the Messages API replaces earlier messages with a summary. On models with preserved thinking, thinking blocks in the turns kept after that compaction can stay valid, under stated conditions.